**The StockPilot workshop only pulls in a handful of packages, doesn't it? And what if uv sync won't resolve them?**

It does use only a handful, four in all: `anthropic`, `rich`, `pyyaml` and `python-dotenv`, as listed in the `pyproject.toml` of the StockPilot workshop (anthropics/cwc-workshops, agent-decomposition folder). Because the project is managed with `uv`, a new dependency is added with this command, where `<pkg>` stands for the package name:

```bash
uv add <pkg>
```

When `uv sync` fails on package resolution, the thing to check is your network: make sure you aren't behind a proxy that blocks PyPI.